**User Usage Report (Claude API)**

The User Usage Report is an endpoint in the beta organization analytics part of the Claude API. Its operation is titled "Get Per-User Token Usage", and it returns token usage broken down by user across a date range. It is called with an HTTP GET request:

```
GET /v1/organizations/analytics/user_usage_report
```

Anthropic's documentation labels this endpoint [Legacy].